**`client.beta.sessions.events.stream`: open it first**

`client.beta.sessions.events.stream` opens the live event stream of a Claude Managed Agents session in the Anthropic Python SDK (beta). In a streaming loop that handles custom tools, this stream is opened before the `user.message` is sent, so the message goes out while the stream is already live.

```python
with client.beta.sessions.events.stream(session.id) as stream:
    client.beta.sessions.events.send(
        session.id,
        events=[{"type": "user.message", "content": [{"type": "text", "text": "..."}]}],
    )
    for event in stream:
        ...
```